**Which credential reads a flagged message on Claude Platform?**

To fetch a flagged message through the Safety Cases API on Claude Platform, authenticate with an access token for flagged messages. Engineers who reuse the Developer API key they already have will see status 404 on these reads, so that status can point to the credential type. After switching to the token, check the environment: if `ANTHROPIC_AUTH_TOKEN` or `ANTHROPIC_API_KEY` is set to some other credential, unset that variable.